Switching a Claude for Office add-in feature off for all users is possible with either of two settings, and the flat list `disabled_features` does it with a value such as `disabled_features='skills.authoring'`. Three finer needs go beyond what that list does well. It cannot disable a feature only on certain documents. It cannot build an allowlist of approved documents, which requires `"effect": "allow"`. Its ability to attribute a block in UI copy or telemetry is limited, compared with a `description` and source on each statement. The setting that covers all three is `access_policies`.